A hobbyist built a weekend prototype on a new Model Context Protocol (MCP) extension. A few days later the extension's design looked different, nobody had announced anything, and her prototype broke.

She had found the extension in an `experimental-ext-<name>` repository, which marks it as Experimental under SEP-3392 (created 2026-09-25). The other place an Experimental extension can live is `specification/experimental/<name>` inside an `ext-<area>` repository.

At this stage any change is allowed, at any time, without notice. The only approval needed comes from an Extension Maintainer, a maintainer listed in the repository's `MAINTAINERS.md`. Implementers can expect nothing from an Experimental MCP extension: the design may change or disappear altogether. If she wants documented breaking changes, she needs an extension that has reached Beta, where real usage is welcome.